**Q: I noticed Claude.ai can make spreadsheets and slide decks for me now. Is there some way to learn how that works so I can do it from my own code?**

Yes. Claude's file creation capabilities, which let it create and edit documents directly in Claude.ai, are powered by Claude's Skills feature. Skills are packages of instructions, code and resources that give Claude specialized abilities. The Claude Cookbook tutorial "Introduction to Claude Skills," published on October 14, 2025, teaches you to use those same Skills from a Python notebook. It covers creating professional documents, analyzing data and automating business workflows with Excel, PowerPoint and PDF generation, and it has a quick start for each of those three formats along with setup and troubleshooting parts.